An organization that wants its messages to Claude, its attached files, and its MCP and tool configuration encrypted under a key it manages is looking for CMEK, short for customer-managed encryption keys, on Claude Platform. A document uploaded with the Files API falls under that key. So does one included inline in a request, which means a developer doesn't need to switch upload methods to get the coverage.